Every night, a build pipeline at a weather-alert service tests the storm summaries that Claude drafts. Someone got it running by pasting in this line from local setup notes:

```bash
export ANTHROPIC_API_KEY="sk-ant-..."
```

The pipeline's new maintainer assumes that a secret key and a browser login are the only two choices. Claude Platform offers two more: Workload Identity Federation and App Attest are both ways to authenticate, alongside API keys and CLI sign-in.

Workload Identity Federation matches this case, because it is the method to set up for code that runs in CI or on a server with an identity provider. Signing in through `ant auth login`, by contrast, is the recommendation for local development. To weigh App Attest against the other three methods, the maintainer can read Claude Platform's Authentication documentation, which compares all four.